After attaching an AWS KMS key to a workspace on Claude Platform on AWS, an engineer may ask whether calls to that key are recorded anywhere. They are, with one condition: the attached key must have taken effect. From then on, for a workspace set up with CMEK (customer-managed encryption keys), the calls to the key are recorded by AWS CloudTrail.